**Case study: a tutoring app whose fallback answer paused**

A tutoring app on the Claude API keeps each lesson on a message thread (the `thread` field), sets `fallbacks` for server-side fallback, and enables Resumable Messages. That feature is in beta under the header `resumption-2026-10-08`.

During one lesson, `claude-sonnet-5-6` refuses partway through an answer and the fallback model steps in. The refusing model's complete blocks are still in `content`, but its incomplete block is not, so the app clears that fragment from the student's view. The same cleanup would apply to a token retry on another model, where the other model never sees the incomplete block.

The fallback model's response then pauses. The thread doesn't store responses from the fallback model, so the app resumes with that response's token and the full conversation. It keeps `model` and `fallbacks` exactly as before, and the fallback model, being the one that paused, continues the turn.

Threads need the full conversation in one other refusal case. A token retry on another model sends it in a new create request or without `thread`.

The team later asked where else Resumable Messages runs. Besides the Claude API, the beta covers Amazon Bedrock (not AWS GovCloud, and on bedrock-runtime through InvokeModel only, not Converse), Claude Platform on AWS, Claude Models on Google Cloud in its Anthropic managed and Google managed forms, and Microsoft Foundry. Use falls under the customer's agreement with Anthropic, such as the Commercial Terms of Service, together with the Beta Services section of the Service Specific Terms.